**Five ways to check a Claude Code hook, compared**

Hooks are automation that Claude Code plugins run in response to events. The hook-development skill in Anthropic's plugin-dev toolkit bundles three utility scripts for developing them in its `scripts/` directory: `validate-hook-schema.sh`, `test-hook.sh` and `hook-linter.sh`. It also recommends two tools from outside that directory, `claude --debug` and `jq`. Each of the five looks at something different.

| Tool | Subject of the check | What it does |
|---|---|---|
| `validate-hook-schema.sh` | The hooks.json file | Validates structure and syntax |
| `hook-linter.sh` | Hook scripts | Checks for common issues and best practices |
| `test-hook.sh` | A hook given sample input | Tests it before deployment |
| `jq` | A hook's JSON output | Validates the output |
| `claude --debug` | Hooks running in Claude Code | Gives detailed logs |

The schema validator and the linter differ in their targets. One examines the configuration, and it is invoked with the path to that file:

```bash
scripts/validate-hook-schema.sh hooks/hooks.json
```

The other examines the hook scripts themselves. `scripts/test-hook.sh` takes a third angle by exercising a hook with sample input ahead of deployment.

To confirm that a hook emits valid JSON, the skill captures its output and pipes it through `jq`:

```bash
output=$(./your-hook.sh < test-input.json)
echo "$output" | jq .
```

Debug mode covers behavior inside a session. According to the skill, the things to look for under `claude --debug` are hook registration, execution logs, input/output JSON and timing information.